**I turned on the memory toolset for my agent on Amazon Bedrock, but one of my threads doesn't get any memory tools, and another can read but never write. What am I missing?**

Enabling the toolset is only one of the conditions. In Claude Managed Agents on Amazon Bedrock (beta), a thread is offered a memory tool only when both of these hold: the `memory_toolset_20261030` entry of that thread's own agent enables the tool, and the session has a `memory_store` resource. Another agent's entry does not count, so check the agent that the thread actually runs. Writing tools have a further requirement: a store must be attached `read_write`. For the thread that only reads, confirm that a store is attached that way and that its agent's entry enables the writing tools.